**Q: Got a GitHub repo full of plugins. How do I point Cowork at it, and what URL format does it want?**

Open **Customize > Plugins** in Cowork, select **Add marketplace** on the Plugins page, and enter the repository's URL. Cowork accepts the standard form:

```
https://github.com/owner/repo
```

For GitHub, it also accepts the shorthand:

```
owner/repo
```

Once the repository is added as a marketplace, the plugins defined in it show up next to plugins from your other marketplaces. They install the same way too: select a plugin and click **Install**. If one includes connectors, add or connect them afterward from its **Connectors** tab.